`claude -p --worktree` runs Claude Code once, non-interactively, in a worktree (a separate checkout). The run exits without asking what to do with that worktree, so removing it is your job. Use git:

```bash
git worktree remove <path>
```

If git refuses because the worktree is locked, unlock it first and then remove it:

```bash
git worktree unlock <path>
git worktree remove <path>
```